In a commerce agent modeled on anthropics/commerce-agents, the list of tools and the static prompt should stay the same from one request to the next. Changing `tools[]` per request, or changing the static prompt per request, is listed as something not to do, with a pointer to the commerce-prompt-caching skill. The instruction comes from commerce-architecture, a skill in the commerce-builder plugin for Claude Code.